To see how an organization's members are progressing in Claude Academy courses, a caller of the Claude API lists their Academy Enrollments. One enrollment covers one member and one course, and it reports that member's progress there. The operation that returns these records is named List Academy Enrollments. It uses the GET method on this path:

```
GET /v1/organizations/academy/enrollments
```